**Q: Claude Code started normally with `--plugin-url`, so I figured the plugin loaded, but its skills aren't there. Wouldn't a bad link have stopped it from launching?**

No, a successful start doesn't show that the plugin loaded. The `--plugin-url` flag makes Claude Code download a plugin's `.zip` archive at startup:

```bash
claude --plugin-url https://example.com/my-first-plugin.zip
```

If Claude Code can't fetch the archive, or the archive is invalid, it starts the session anyway without that plugin and records a plugin load error. To review it, run `/plugin` to open the plugin manager and go to the **Errors** tab. The two things to verify are that the URL is reachable and that the file it returns is a valid `.zip` archive of the plugin.